**`PreToolUse` and `PermissionRequest`: when each hook fires**

`PreToolUse` and `PermissionRequest` are two Claude Code hook events that match on tool name but fire at different times. `PreToolUse` hooks run before every tool call, whether or not the call needs permission. `PermissionRequest` hooks run only when Claude Code is about to ask you for permission, or when it would otherwise auto-deny a call that can't prompt. Neither event fires for `EndConversation` calls.